# Code review: a web search result logger for the Claude API (Python)

The submitted function reads a Messages API response as a parsed JSON dictionary and logs the pages that the web search tool found.

```python
def log_sources(body):
    for block in body["content"]:
        if block["type"] == "web_search_tool_result":
            if not block["content"]:
                raise RuntimeError("search failed")
            for result in block["content"]:
                print(result["url"])
```

**Comment 1: the failure test is wrong.** An empty `content` list signals a search that worked and matched nothing, so raising there reports a false failure.

**Comment 2: real errors crash the loop.** When the tool fails, the HTTP status stays 200 and `content` becomes a single `web_search_tool_result_error` object. Iterating over that dictionary yields string keys, and `result["url"]` then breaks. Branch on the shape and record `error_code`, which is one of six values: `too_many_requests` for rate limiting, `invalid_tool_input` for a bad query parameter, `max_uses_exceeded` for going past the use cap, `query_too_long` for an overlong query, `request_too_large` for an oversized request (a long domain filter list is the typical cause), and `unavailable` for an internal error.

**Comment 3: useful fields are ignored.** Each `web_search_result` also offers `title` and `page_age`, the time the site was last updated. Its remaining field, `encrypted_content`, is meant for passing back to the API in later turns.

Suggested revision:

```python
def log_sources(body):
    for block in body["content"]:
        if block["type"] != "web_search_tool_result":
            continue
        content = block["content"]
        if isinstance(content, dict):
            print("search error:", content["error_code"])
        elif not content:
            print("no matches")
        else:
            for result in content:
                print(result["title"], result["url"], result["page_age"])
```